A wedding-planning service checks venue websites for open dates. Its developer maintains a pile of hand-written scrapers that break whenever a venue redesigns its calendar page. The service already uses Claude Haiku 4.5 for drafting emails to couples, and the developer wonders whether an upgrade would let the model work with the websites too.

The feature to look at is the browser use tool. It is a new capability on Claude Haiku 5.5 compared with Claude Haiku 4.5, so the developer would run the venue checks on Claude Haiku 5.5.

The tool's arrival demands nothing from existing code: it is an addition with no required action. The move from Claude Haiku 4.5 does bring separate breaking changes that the email code should be checked against, such as errors for `budget_tokens` and for assistant message prefill.